**Checking which paths Claude created in an eval run**

A grader in a Claude Code plugin eval (v2.1.269 or later) can be shown the paths that Claude newly created, each on its own line. Only names appear, never what is inside the files. Suppose a scaffold script, which prepares the workspace before Claude starts, writes `README.md` and Claude then edits it: that path isn't listed, because scaffold-created files and merely modified files are excluded. This view is selected with the value `files`, set as `target` on a `regex` grader or `focus` on an `llm` grader.